**MCP resources**

Resources are the Model Context Protocol (MCP) primitive for exposing read-only data from an MCP server. They come in two kinds. A direct resource has a static URI, while a templated resource takes parameters. Among the three MCP primitives that connect Claude to external services (tools, resources and prompts), resources are the app-controlled one.